Marek charted pass rate against token usage for his multi-turn coding agent, and all the configurations bunched together in one thin stripe where he couldn't tell them apart. He had plotted total tokens. The eval-audit-and-sweep skill, part of Anthropic's "Picking the Right Model" workshop materials in anthropics/cwc-workshops, avoids this by plotting average output tokens per task instead. Its reasoning is that in multi-turn agents the repeated system prompt dominates total token counts and collapses every cell, meaning each model-and-parameter combination, into a narrow band. The skill still has Claude record both `input_tokens` and `output_tokens`, summed across all turns for agentic runs, since both feed the cost figures. For the token plot, though, only output tokens go on the x-axis, with pass rate (%) on the y-axis.